# Troubleshooting: 400 errors about tool and thinking blocks in Claude Code

Claude Code sends the conversation history with its requests to the Claude API. That history contains `tool_use` blocks (tool calls), `tool_result` blocks (their results) and `thinking` blocks. Two problems with these blocks produce HTTP 400 errors, and they have different fixes.

## Symptom 1: the blocks are out of sequence

```text
API Error: 400 due to tool use concurrency issues. Run /rewind to recover the conversation.
API Error: 400 orphaned tool_result in conversation history. Run /rewind to recover the conversation.
API Error: 400 duplicate tool_use ID in conversation history. Run /rewind to recover the conversation.
API Error: 400 ... unexpected `tool_use_id` found in `tool_result` blocks
API Error: 400 ... thinking blocks ... cannot be modified
```

**Cause.** All five wordings report one condition: the order of `tool_use`, `tool_result` and `thinking` blocks differs from what the API expects.

**Fix.** On Opus 4.7 or Opus 4.8, start with `claude update`. Claude Code releases older than v2.1.156 can hit this error during normal tool use, and `/rewind` doesn't clear it there. Then run `/rewind`, or press Esc twice, to return to a checkpoint from before the corrupted turn, and continue from that point.

## Symptom 2: a redacted thinking block is refused

```text
API Error: 400 ... Invalid `data` in `redacted_thinking` block
```

**Cause.** An earlier turn carries a `redacted_thinking` block that the API couldn't accept.

**Fix.** Usually there is nothing to do. Claude Code drops the conversation's earlier thinking from the request and tries once more, so the session goes on and the error stays hidden. Before v2.1.282, the refused block stayed in place and each later turn failed identically. If every turn fails on v2.1.281 or earlier, run `claude update` and resume the session. Should the error persist, `/clear` starts a conversation without the block.